# Adding a second quick tool to a Claude async tool loop

You have Anthropic's Python async tool loop running against the Claude Messages API with `claude-opus-5-6`, and you want another instant tool, `get_branch`, beside the slow background tool `run_tests`. Declare it in `tools`, then give it a branch in the dispatcher that produces each call's first result:

```python
for call in calls:
    match call.name:
        case "run_tests":
            first_results.append(start_tests(call.id, call.input))
        case "list_packages":
            first_results.append(
                {"type": "tool_result", "tool_use_id": call.id, "content": "api, web"}
            )
        case "get_branch":
            first_results.append(
                {"type": "tool_result", "tool_use_id": call.id, "content": "main"}
            )
        case "wait":
            pass  # Answered after every new call has started
        case _:
            first_results.append(
                {
                    "type": "tool_result",
                    "tool_use_id": call.id,
                    "content": f"Unknown tool: {call.name}",
                    "status": "failed",
                }
            )
```

Model the new branch on `list_packages`, which returns its final result immediately whether or not tests are in progress. `run_tests` is just as prompt: `start_tests` submits the work to a thread pool and hands back a result with `"status": "running"`. No branch waits on background work.

Leave two branches untouched. The `wait` case does nothing on purpose. Wait calls are answered in a second pass, once all new calls have started, so the answer can account for a test run that began in this very response. Answering inside the dispatcher could report that no call is running just before one starts.

The fallback `case _` guarantees that every call in the response has a result. If you declare `get_branch` but forget its branch, the call comes back as `Unknown tool: get_branch` with `"status": "failed"`.